An engineering manager named Hana reviews teammates' requests for more Claude spending room. Before weighing an open one, she has been messaging the person to ask how much they have used so far, then copying their answer into her notes.

The Claude API's Get Spend Limit Increase Request endpoint can replace that exchange. While a spend limit increase request is `pending`, the response includes a live `spend_summary` for the requester, meaning the person who asked, at the request's period. Hana fetches it with:

```
GET /v1/organizations/spend_limit_increase_requests/{spend_limit_increase_request_id}
```

The example response shows `spend_summary` carrying fields such as `amount`, `currency`, `period` and `period_to_date_spend`. The live summary is described for the `pending` state specifically, so Hana checks the request's `status` field before treating the figures as current.